**Q: My chat app sometimes queues two user messages in a row before the bot replies. Will the Claude API choke on that? And is there a cap on how many messages I can send?**

Two in a row is fine. Claude models are trained on alternating `user` and `assistant` turns, and the Claude API combines consecutive turns with the same role into a single turn. Your two queued user messages are treated as one `user` turn.

Every entry in the `messages` parameter must be an object with a `role` and `content`:

```json
[
  {"role": "user", "content": "Hello there."},
  {"role": "user", "content": "Can you explain LLMs in plain English?"}
]
```

The cap is 100,000 messages in a single request, including requests to the beta `POST /v1/messages/count_tokens` endpoint.